Only the Messages API, among the three paths for building with Claude, makes the developer write the agent loop. On the Claude Agent SDK the loop is provided and runs in a process the developer operates. On Claude Managed Agents the loop is hosted by Anthropic, along with tool execution and the runtime. Writing the loop is part of what gives Messages API developers the most control of the three paths.